# Checklist: before you change a workspace's data settings

Use this list on Claude Platform or Claude Models on Google Cloud (Anthropic managed) when your organization has Enterprise Frontier Safeguards (EFS) or Enterprise Data Controls, which is in beta on Claude Platform. It covers Access Transparency, the record of Anthropic personnel viewing your data, delivered as `anthropic_access` events in the Compliance API Activity Feed.

- [ ] **Check whether the change is a trigger.** Turning on EFS, attaching a customer-managed key, or turning off Anthropic Human Review each switches Access Transparency on for that workspace automatically. One of the three is enough. On Claude Models on Google Cloud (Anthropic managed), using EFS is the only way to turn Anthropic Human Review off.
- [ ] **Accept that there is no off switch.** You can't turn Access Transparency off once one of these actions has enabled it.
- [ ] **List the workspaces you are not changing.** They produce no records unless Access Transparency is on for your entire organization.
- [ ] **Allow for the start-up time.** Recording begins within 2 hours after Access Transparency turns on.
- [ ] **Allow for delivery time.** Each event can reach the feed as late as 2 business days after the access it describes.
- [ ] **Confirm that the Compliance API is on.** You can't read events without it. If it gets turned off, Anthropic continues to record Access Transparency events, and they become readable when you turn it on again. The rest of your organization's activity goes unrecorded during that period and can't be recovered.